**`claude self-hosted-runner` (Claude Code 2.1.224)**

The `claude self-hosted-runner` command arrived in Claude Code 2.1.224, released August 7, 2026, as the entry point to a feature called self-hosted environments. Running it turns a machine or container that you own into a place where Claude Code sessions can run. The release covered sessions from Claude Code on the web, on mobile, and on desktop. It was added for Team and Enterprise plans.

```
claude self-hosted-runner
```